The test agent is the agent that calls tools while an administrator tests a Keycloak realm that accepts workload authorization grants from a self-hosted Claude Managed Agents deployment. Its Keycloak user is added like any other agent's: create a user with no group, assign roles, and link the user to the agent through the identity provider. This user receives the role of every scope. Delete it after any testing, since anyone who can start that agent's sessions has all of the scopes.